To work out who owns an unfamiliar blockchain address, a TRES Finance user can look at its network, how many transactions it has and its fiat volume; these appear on a tab called "Address details". Names and tags then go on a separate tab, "Contacts", which follows the TRES contacts template so it can be imported into TRES afterwards. Both tabs belong to the workbook that the TRES Finance plugin's `tres-export-3rd-party-contacts` skill produces.